**Memo to the network team: Git connectivity for our self-hosted Claude Managed Agents server**

We want agent sessions to start with our repositories cloned in their sandboxes, so that agents can read code and push changes. This memo lists what we need from you.

**Traffic path.** Git requests from a sandbox pass through our self-hosted Claude Managed Agents server, which adds the access token as it relays them. The token itself never reaches the sandbox. Sessions are limited to Git hosts that we allow in the server's settings file under `git.allowed_hostnames`.

**Request 1: a direct route.** The server connects straight to the Git host. Git traffic does not use `HTTPS_PROXY`, so having that variable set does nothing for it. Please allow the connection from the server to each host on our list.

**Request 2: DNS ownership.** For every hostname that resolves to a private address, tell us who controls its DNS records, because the answer changes our configuration:

| Who controls the records | What we configure |
|---|---|
| We do | The hostname goes in `git.allowed_hostnames` and also in `git.private_hostnames`, the latter without a port |
| Someone else | The host's IP address goes in `git.allowed_hostnames` and in repository URLs |

**Request 3: certificate authorities.** Tell us whether any host's certificate was issued by a private certificate authority. If so, we have to trust that authority as part of allowing the host.

**Order of work on our side.** We list the hosts, handle private addresses according to the table, trust any private authority, and apply the settings change last.